Suppose a steel delivery is running two weeks late. In Anthropic's illustrative example, the buyer asks Claude to identify the affected customer orders and report how much steel other sites hold. After the buyer's approval, Claude can release a purchase order to a different supplier and reschedule the affected production, and the buyer's own Infor permissions determine what Claude can access. Anthropic gave this example, when launching Claude for Manufacturing, to show the changes made possible by Infor's plugin for Claude.